**Last access decides which saved files go**

How recently a file was accessed is the signal for cleaning up the directory where Claude stores what it learns. If `/memories/old_file.txt` has sat untouched for a long time, a periodic cleanup in your application should remove it. Your infrastructure holds the files and runs every operation on them, so this safeguard is yours to build. For the Claude API's memory tool, the practice is called memory expiration.